**Older laptops ignore the host limit**

At a logistics company, Darnell pushed a host list under the key `allowedEgressHosts` to every machine running Claude Desktop on third-party (3P). On recently updated laptops, Claude's browsing stays within the listed hosts. On the warehouse office's older laptops, Claude opens sites that aren't on the list.

The cause is the key's name. `allowedEgressHosts` is the newer name, and its earlier name is `coworkEgressAllowedHosts`. An earlier version of Claude Desktop ignores the newer name, and then it doesn't limit the built-in browser to the listed hosts.

For devices on a version before Claude Desktop 19.28495.0, Darnell sets the list under `coworkEgressAllowedHosts`. An administrator on a Claude apps gateway uses `coworkEgressAllowedHosts` too. With either name, Claude Desktop doesn't check some connections that a page's scripts open, so Darnell also enforces the limit at the firewall or proxy.